**Passing CLI flags to Claude from a workflow**

To hand several command-line flags to the Claude CLI from a GitHub Actions step, a workflow can list them one per line in a multi-line block. The Claude Code Base Action's README does so when it combines allowed tools with a turn limit:

```yaml
claude_args: |
  --allowedTools "Bash(git:*),Read,Glob,Grep"
  --max-turns 5
```

A lone flag fits in a quoted string, as in `'--allowedTools "Bash(git:*),Read,Glob,Grep"'`. Both forms use the same input of `anthropics/claude-code-base-action`, named `claude_args`.